**Q: My app has to tell Claude when to run each function on my MCP server, right?**

Not for tools. In MCP (Model Context Protocol), tools are the model-controlled primitive, meaning that Claude controls them entirely. A tool is a function that your server makes available, and Claude is the one that decides when to call it. The results are then used directly by Claude to accomplish the task it is working on. If you want your application code to decide when data gets fetched, the primitive for that is a resource, which is app-controlled. If you want a person to start something on demand, the primitive is a prompt, which is user-controlled.